**Q: Some of our Claude API traffic is created under user profiles. Will an access record point back to the profile?**

Yes, through `user_profile_id`. When Anthropic personnel access content, or content is preserved, the Access Transparency event on the Compliance API Activity Feed names the user profile that the content was created under. The value is a string in tagged ID format (`uprof_...`). It identifies the profile tied to the content, not the Anthropic employee, whose identity isn't disclosed.

The field is conditional: it appears only when the content was created under a user profile. For the rest of your traffic, the key is absent from the event, so treat it as optional when you parse `anthropic_access` activities.